# Worked example: sending Opus 4.6 traffic in Claude Code to one Bedrock inference profile

A platform team runs Claude Code on Amazon Bedrock and wants Opus 4.6 usage to go through a single inference profile for cost allocation. The setting for this is `modelOverrides`, an object whose keys are Anthropic model IDs and whose values are provider model IDs.

The team adds this to `settings.json`:

```json
{
  "modelOverrides": {
    "claude-opus-4-6": "arn:aws:bedrock:us-east-1:123456789012:inference-profile/example"
  }
}
```

From then on, every call for Opus 4.6 goes to the named inference profile, because a model picker entry with a mapping uses the mapped value when it calls the provider API. The key is unset by default and is accepted in user, project, local and managed settings files.

The same technique applies beyond Bedrock. Administrators on Google Cloud's Agent Platform and Microsoft Foundry also use `modelOverrides`, pointing each model version at a specific inference profile, version name or deployment. Governance, cost allocation and regional routing are the usual reasons.

A teammate suggests getting the same result by renaming a row with `modelPicker`, the setting (v2.1.242 or later) that lists rows for the `/model` picker. Renaming does not route anything, because a row's `label` alters only the text displayed and never which model Claude Code runs. What selects the model in a `modelPicker` row is its `model` value, which Claude Code takes verbatim. That value can be anything the `--model` flag accepts: an alias like `opus`, an Anthropic model ID, or a provider-format ID for Amazon Bedrock, Google Cloud's Agent Platform, Microsoft Foundry or an LLM gateway.